**Code review: migrating an old text editor tool handler to Claude Opus 5.6**

A Python service gives Claude the text editor tool, the Anthropic-defined tool for viewing and editing files. Its handler was written for `text_editor_20241022`, the initial version released on October 22, 2024 with the now-retired Claude Sonnet 3.5. A pull request moves it to Claude Opus 5.6 (`claude-opus-5-6`) with these definitions:

```python
tools = [
    {
        "type": "text_editor_20250728",
        "name": "str_replace_based_edit_tool",
    }
]

handled_commands = ["view", "create", "str_replace", "insert", "undo_edit"]
```

**Comment 1: remove `undo_edit`.** The list copies the five commands of the October 2024 version. They also suited `text_editor_20250124`, the version optimized for Claude Sonnet 3.7, whose capabilities equal its predecessor's. (Its change log entry of March 13, 2025 marks the start of standalone documentation for the tool.) The Claude 4 release of April 29, 2025, `text_editor_20250429`, took `undo_edit` out and preserved everything else. `text_editor_20250728` adds some fixes and an optional `max_characters` parameter without restoring that command. Four entries should remain:

```python
handled_commands = ["view", "create", "str_replace", "insert"]
```

If the service needs to restore files, it can copy each file to a backup before an edit.

**Comment 2: the name is correct.** The April 2025 version updated the tool name to reflect its `str_replace`-based architecture, and `str_replace_based_edit_tool` is the name to send with `text_editor_20250728`.

**Comment 3: recheck this list when tools are added.** Other Claude tools can sit beside the text editor in `tools`. For each addition, confirm that the tool version matches the model and count its extra tokens along with the text editor's.